**I always restart my stuck Claude Code window after logging in from a second terminal. A colleague says that's unnecessary. Who's right?**

Your colleague, with conditions. An interactive Claude Code session showing `Not logged in · Please run /login` starts using the new login on its own, with no restart, when you sign in with your claude.ai account in another Claude Code window. That other window must use the same configuration directory as the stuck session.

Your habit is still correct on older macOS installs. Before v2.1.286 on macOS, the session could keep showing the message after you signed in from another window. On those versions, restart the session that shows the message.